A developer at an online store feeds model output straight into a parser, so a friendly sentence ahead of the data would break it. Anthropic's article "Best practices for prompt engineering for 2026," published November 10, 2025, showed prefilling, or starting the AI's response for it, as a fix. It said that without a prefill Claude might say "Here's the JSON you requested: {...}". Its API example ended the messages list with an assistant message holding an opening brace:

```
messages=[
    {"role": "user", "content": "Extract the name and price from this product description into JSON."},
    {"role": "assistant", "content": "{"}
]
```

The article said the AI would continue from the opening brace, outputting only valid JSON. For chat interfaces, it said prefilling can be approximated with a very explicit instruction: "Output only valid JSON with no preamble. Begin your response with an opening brace."